**Keeping the code hidden until launch**

Tomás leads a two-person studio that is preparing a Claude plugin for game-level design notes. The launch is weeks away, and he would rather not open the GitHub repository to the world yet. He had planned to delay the whole submission until release day.

Waiting isn't necessary. A plugin's GitHub repository can stay private while the developer validates it and submits it to Anthropic's directory through the developer portal at claude.ai/directory/manage. The one deadline is publication: the repository must be public before the listing goes live. Tomás can run **Validate** and select **Submit for review** now with the repository still private, then switch it to public ahead of the listing going live.